**Requesting an enrollment URL for a user profile in Rust**

An enrollment URL for a user profile is produced by a `POST` to `/v1/user_profiles/{user_profile_id}/enrollment_url`, and in the Anthropic Rust SDK the awaited result has the type `BetaUserProfileEnrollmentUrl`. The method behind this beta request sits directly on the user profiles client, with no sub-client in between. It is `client.beta().user_profiles().create_enrollment_url`, and its argument is a `UserProfileCreateEnrollmentUrlParams`.

```rust
// request is a UserProfileCreateEnrollmentUrlParams
client
    .beta()
    .user_profiles()
    .create_enrollment_url(request)
    .await
```